The "Tell Claude what to change" box adds specific information to Claude's memory in the new memory experience. It is reached through Settings > Your Claude by selecting "Open" next to Claude's memory, or through Settings > Memory in the older Settings layout. Asking Claude in chat also works. The box is useful after a memory import, because Claude's memory is designed to focus on work-related topics and may not retain imported personal details unrelated to work.